Sunita manages a restaurant group and has set up a few recurring business reports over time. She wants to count them, check that they have been running, delete one she no longer reads and start a new automated assistant.

Pine Labs One, a connector between Claude and a merchant's Pine Labs account, lets merchants manage PineAI agents, chat sessions and scheduled business reports. Its listed tools include these groups:

- Agents: `createAutonomousAgent`, `enableAgent`, `getAgents`
- Chat sessions: `createChatSession`, `getSessionMessages`
- Schedules and runs: `createSchedule`, `deleteSchedule`, `getScheduleCount`, `getScheduleRuns`, `getRunHistory`

Going by the tool names, Sunita's count maps to `getScheduleCount`, her check on past runs to `getScheduleRuns` and `getRunHistory`, the unwanted report to `deleteSchedule`, and the new agent to `createAutonomousAgent`.